"Can I attach our key to the workspace that keeps nothing?" asks a developer at a crossword-publishing company. Their clue-generation service runs in a Claude Platform workspace set to zero data retention (ZDR), and the company now wants to manage its own encryption key.

The feature is customer-managed encryption keys (CMEK), and it limits which workspaces can take a key. A key attaches only to a workspace that meets one of two conditions:

- It has **Standard data retention**, which is 30 days.
- It uses Enterprise Frontier Safeguards, which is in beta.

A workspace that meets neither condition can't have a key attached. The developer should therefore check the retention setting of the clue-generation workspace first. To use CMEK for that service, the company needs to run it in a workspace with Standard data retention or with Enterprise Frontier Safeguards.